**`skill_name_taken` on Update Plugin**

`skill_name_taken` is an HTTP 409 `error_code` from Update Plugin (`POST /v1/organizations/plugins/{plugin_id}`) in the Claude Enterprise Plugins API. It applies when the Plugin is in the organization's library marketplace and the request names a version other than the one currently served. If that version would add a skill with the same name as an organization skill that the Plugins API does not list, it is refused. The response carries the clashing name in `details.skill_name`.